**Q: Is healthcare a serious, ongoing focus for Anthropic, and is it true that Apple Health is one of its partners?**

Yes on both counts, according to Anthropic. Its healthcare solutions page says the company is investing in healthcare for the long term and has a dedicated healthcare team. Apple Health appears among the data partners Anthropic names, alongside Function, HealthEx and Android Health Connect. Anthropic describes this network of data partners as expanding, and it also promises Claude capabilities that grow with its healthcare customers.